**The "don't accept grants" rule**

"Don't accept grants" is the rule for three situations involving workload authorization grants, the JWTs that a self-hosted Claude Managed Agents deployment signs to obtain access tokens. It applies when the authorization server can't make every required check (Keycloak is the single exception here), when the authorization server serves several tenants, and when the MCP server serves several tenants. In these cases, the deployment's operator first asks their Anthropic account team.